**Which response headers does the TypeScript SDK's retry logic obey?**

*Experienced with HTTP clients, new to Anthropic's. I assume status code plus backoff and nothing else?*

Two headers come into play in the Anthropic TypeScript SDK, and each answers a different question.

`x-should-retry` settles whether another attempt happens. Its value is `true` or `false`, and when a response includes it, the SDK follows it instead of the status code. A 429 is retried by default, for example, but not when it arrives with `x-should-retry: false`.

`retry-after` settles timing: the SDK waits as long as that header says before trying again. The alternative is a short exponential backoff. The number of retries is a separate matter, controlled by the `maxRetries` option, which defaults to 2.